**Q: How do I launch the guided demo in the Agent SDK workshop? Do I cd into `01-guided-demo` first?**

Stay at the root of the `anthropics/agent-sdk-workshop` repository and run:

```bash
./workshop demo
```

That command starts the demo's Python agent, whose task is to prepare a company briefing. From there, the routine has four steps:

1. Run `./workshop demo` from the repository root.
2. Read the output.
3. Open `config.py` and flip the next switch.
4. Repeat.

The switches are three booleans, `ENABLE_TOOLS`, `ENABLE_SUBAGENTS` and `ENABLE_MEMORY`, changed in that order and one at a time. Counting the baseline run with all of them off, you run the command four times.